**Q: I work in law firm operations. What exactly did Athena Intelligence automate at that big firm, and how was it done before?**

The task was monthly compensation memos at an AmLaw 100 law firm. According to Anthropic's case study on Athena Intelligence, Claude now generates and distributes all 400 of them end-to-end on the Athena platform, running overnight with zero manual intervention. The earlier process took 2–3 days every month. It involved Excel macros, individual PDFs, and manual drops into secure SharePoint folders, along with a two-person verification check. Athena's list of results describes this as 400 monthly legal memos fully automated at a top-tier law firm.